**Detecting camera or microphone permission changes in the Zoom Video SDK for Web**

Permission for the camera or the microphone can be in one of three states in the Zoom Video SDK for Web: 'granted', 'denied' or 'prompt'. An app learns of a change through a payload whose `state` holds that value and whose `name` says which device is affected, 'camera' or 'microphone'. The event carrying this payload is `device-permission-change`. The listener below logs only the case of a denied permission:

```javascript
client.on('device-permission-change', (payload) => {
  if (payload.state === 'denied') {
    console.log(`${payload.name} permission: ${payload.state}`);
  }
});
```